The Claude's connectors tab, found at Organization settings > Claude Tag > Claude's connectors, is where an admin adds Datadog to Claude Tag. Click Add, select the Datadog entry for the Datadog account's site, fill in the connect form, and click Connect to save the connector. The first credential added for a service from this tab is on in every workspace and channel as soon as it is saved, so settle any narrower reach before saving.